Prompt engineering, the practice of shaping a prompt to guide a model's output, is the method Anthropic recommends to developers who prefer shorter responses from Claude. The developer uses the prompt to lead the model toward the desired length. This is useful with current models such as Claude Opus 5.6 and Claude Sonnet 5.6, because Claude's engaging responses suit rich, human-like interactions and a given application may call for something briefer.